Provisioning a tunnel and refreshing its server certificate are separate jobs in MCP tunnels on Claude Platform, which are in research preview, and the setup component gives each its own command. When you need a tunnel attached or created, along with its CA, server certificate and tunnel token, run `setup init`. When everything is already in place and only the server certificate needs reissuing, `setup renew-cert` is the one to use.